**From about 340 MB to about 75 MB**

A download of about 75 MB, in place of one of about 340 MB, is what Anthropic's changelog reports for installing or auto-updating one of its tools natively on Linux x64. Both sizes are approximate, and Linux x64 is the platform they are stated for. The changelog gives the cause as zstd compression, which is now applied to the native binary. The tool in question is the Claude Code CLI.